**A colleague mentioned a trailer manufacturer in Anthropic's small business write-up that built its own tools very quickly. What's the story there?**

The company is Liberty Trailers, a three-plant trailer manufacturer in Indiana owned by Mike Teso. According to Lina Ochman's September 10, 2026 article on Anthropic's Claude SMB Tour workshops, Teso built a reconciliation tool for a newly acquired factory in about 15 minutes. His IT director, who had spent years saying he did not need AI, replaced paper production schedules with live dashboards in days rather than months. Ochman, Anthropic's Head of U.S. SMB, cites Teso to illustrate how owners with no software background are using AI to build tooling for their specific pain points.